**Q: How much time does Spellbook actually save on a contract? I keep hearing "10x" and want to know what it measures.**

A: The figure compares lawyer time per agreement. Anthropic's customer case study on Spellbook, a legal AI company whose Claude-powered agents draft and review contracts inside Microsoft Word, reports that an agreement that took 10 hours of lawyer work took about one hour with those agents. Scott Stevenson, Spellbook's CEO and co-founder, called the change "a true 10x efficiency improvement." The 10-hour baseline describes contract work before large language models, when lawyers read every line by hand. The case study notes that at a top firm where a partner bills $1,000 an hour, those 10 hours made an agreement a $10,000 document.